**Code review thread: enabling context editing for all triage runs**

*The pull request turns on context editing for every run of a Claude Sonnet 5 triage agent that already uses prompt caching and input trimming (image resizing and tool search). It clears at least 2,000 tokens once the prompt passes 20,000 and keeps the three latest tool uses.*

**Reviewer:** Those thresholds match what Anthropic used on its 20-issue triage job on August 19, 2026. There, context editing made a $0.42 USD run cost 73% more.

**Author:** Would larger thresholds fix it?

**Reviewer:** Anthropic's long variant cleared at least 40,000 tokens once the prompt passed 50,000, also keeping three tool uses. Cost rose 4% from $1.09 USD, which Anthropic counts as no change because it is under 10%. It did not produce a saving.

**Author:** What about compaction instead?

**Reviewer:** For short runs, the measurement gives little reason. Triggered at 50,000 input tokens, it ran once near the end and cost 7% less, again no change. On the long job, with the trigger at 80,000, it cost 32% less.

**Author:** And the prune that rewrites large search results?

**Reviewer:** It had nothing to do on the 20-issue job, since no result exceeded 2,000 characters. On the long job it led, at 39% less.

**Author:** Doesn't the prune lower our cache reads?

**Reviewer:** It did in Anthropic's long runs, by the same amount as context editing. Each read 85% of prompt tokens from the cache, compared with 95% with no lever. The prune read 89% on the first request after a task boundary and 81% elsewhere. Equal cache shares came with very different costs, so please compare cost per run.

**Requested change:** Leave short runs on the baseline, and test the prune and compaction on long runs.